# Overheard at a pairing session: two tools named `find`

Two engineers were wiring the browser use tool (`browser_toolset_20260801`) into a Python service on the Claude API. The service already declared a custom tool called `find` for searching product records.

**Mira:** My router looks at `block.name`. If it says `find`, I search the records.

**Dan:** The browser toolset has a `find` member too. A custom tool is allowed to share a member's name, so `name` alone can send a call to the wrong code. Route on (`toolset_name`, `name`).

**Mira:** How do I know which browser operation is wanted? Is there an `action` key?

**Dan:** No. The block's `name` is the operation, like `type` or `key`, and it's tagged `"toolset_name": "browser"`. The `input` holds that member's own parameters and nothing else.

He sketched the heart of `process_tool_calls`, which starts with `failed = False` and an empty `tool_results` list:

```python
for block in response.content:
    if block.type != "tool_use" or block.toolset_name != "browser":
        continue  # route custom tools here
    result = {"type": "tool_result", "tool_use_id": block.id, "toolset_name": "browser"}
    if failed:
        result["content"] = "Not executed: an earlier action in this turn failed."
        result["is_error"] = True
    else:
        try:
            result["content"] = handle_browser_action(block.name, block.input)
        except Exception as err:
            result["content"] = f"Error: {err}"
            result["is_error"] = True
            failed = True
    tool_results.append(result)
```

**Mira:** We haven't written the browser `find` handler yet. Can I ignore those calls?

**Dan:** They still need an error result, and so do calls to members we disabled. Our dispatcher, `handle_browser_action`, maps names to handlers and ends with this line:

```python
raise ValueError(f"Unknown or unimplemented member: {name}")
```

The `except` branch turns that into `"Error: ..."` content with `is_error` set to `True`.